**Q: We use both github.com and GitHub Enterprise Server. Can I key agent proxy profile grants on the installation ID alone?**

Not safely, because installations on different hosts can share the same numeric installation ID. In a `github_access` entry of the Compliance API's `ccr_agent_proxy_profile_created` activity, `ghe_configuration_id` identifies the GitHub host configuration that the installation belongs to. It distinguishes installations that have the same `github_installation_id` across github.com and GitHub Enterprise Server hosts.

The field is an optional, nullable number, and it is absent for github.com installations. When you track which GitHub App installations a Claude Code agent proxy profile can use, key on the pair of `github_installation_id` and `ghe_configuration_id`, and allow for the second value to be missing.